The highest batch rates in Anthropic's October 8, 2024 pricing for the Message Batches API were $37.50 / MTok for output and $7.50 / MTok for input, with MTok standing for a million tokens. They applied to the model Anthropic positioned for complex tasks, which offered a 200K context window: Claude 3 Opus.